A backend developer at a logistics firm has to build a shipments screen where users filter, sort and page through records however they like, and she wants an AI assistant that writes the query code correctly. Her project already uses DynamicWhere.ex, the .NET library for dynamic filtering, sorting, paging, joins and grouping on Entity Framework Core.

The Claude marketplace lists a plugin with the same name, DynamicWhere.ex. Its stated purpose is to help Claude write correct C# and JSON for that library. Both languages are named because the library's queries are JSON-driven and run in .NET code. To use it, she opens the plugin's listing at claude.com/marketplace/plugins/dynamicwhere-ex and selects "Add to Claude". The plugin covers the operations that her shipments screen needs: filtering, sorting and paging.